# Commit plan: five small changes from Claude Mythos 5.1 to Claude Mythos 5.2

This plan suits a Python agent on the Claude Messages API. Claude Mythos 5.2 is limited to organizations verified through Anthropic's verification programs, so confirm access first. Release the commits together.

**Commit 1: swap the ID.**

```python
model = "claude-mythos-5-1"  # Before
model = "claude-mythos-5-2"  # After
```

**Commit 2: replace the computer use tool.** Declare `computer_toolset_20260801` and adapt the agent loop to the toolset. A `tools` entry of type `computer_20251124` gets a 400 error from Claude Mythos 5.2 on every platform but Amazon Bedrock.

**Commit 3: update the advisor.** The advisor tool, which is in beta, pairs an executor model with an advisor model. When Claude Mythos 5.2 is the executor, the advisor's `model` has to be `claude-mythos-5-2` or `claude-fable-5-2`.

**Commit 4: stop editing history.** If the agent assembles the `messages` array itself, test it against `claude-mythos-5-2` for edits to earlier turns and resolve each `prefix_binding_mismatch` entry that appears. Make the history append-only, so that new turns are added and old ones stay untouched. A side benefit is that the prompt cache stays warm.

**Commit 5: branch on refusals.** Handle `stop_reason: "refusal"`, and look at `stop_details.category` before the code touches response content.

**Work that lives outside the diff.** Repeat the effort sweep, in which you compare effort levels on your workload, and record fresh cost and latency baselines. Reread the system prompts, skills and other instructions being carried over, since they were designed for earlier models.